**Q: Just cloned riv2025-long-horizon-coding-agent-demo. Which files should I read first?**

The onboarding guide of this archived repository ranks ten files, and its top four are these:

1. `bedrock_entrypoint.py` is the orchestrator, covering container startup and GitHub mode setup.
2. `claude_code.py` runs to about 2000 lines and holds the agent session loop, the state machine and message construction.
3. `src/security.py` is the enforcement layer, and the guide says to understand it before touching anything else.
4. `src/config.py` holds the constants: the model default, ports, bash command allowlists and blocked patterns.

Fifth on the list is `prompts/canopy/BUILD_PLAN.md`, which describes what the agent is asked to build.